**What do `model_switch=A->B` and `model_drops=3` mean in my preserved-thinking tool output? Neither shows up in my break total.**

That separation is deliberate. `prefix_diff.py`, which compares pairs of Claude API requests, prints `model_switch=A->B` on the pair where the `model` field changed. It never marks the field change as a MISMATCH, because `model` is not part of the conversation record that a thinking block's signature covers. The preserved-thinking probe counts blocks the current model couldn't read, which the API reports as `model_binding_mismatch`. You see them as `model_drops=N` per turn (three in your case) and `model_drop_turns` per conversation. Both counts stay outside the prefix-break count, which is for edits to earlier content.